**Want to show Claude Fable 5.2's reasoning in a debug panel. PHP. What flag?**

Add `'display' => 'summarized'` to the `thinking:` argument. Showing thinking text is opt-in on Claude Fable 5/5.1/5.2, Mythos 5/5.1/5.2, Opus 4.7+ and Sonnet 5+. The default display on those models is omitted, which means `$block->thinking` is empty unless you ask for a summary. With the Anthropic PHP SDK:

```php
$message = $client->messages->create(
    model: 'claude-fable-5-2',
    maxTokens: 16000,
    thinking: ['type' => 'adaptive', 'display' => 'summarized'],
    messages: [['role' => 'user', 'content' => 'Solve: 27 * 453']],
);
```

Your panel then reads summarized thinking text from the `thinking` property of each `ThinkingBlock` in `$message->content`. Sending only `['type' => 'adaptive']` to Claude Fable 5.2 leaves that text empty.